There's no need to strip out dead entries before writing a Slack Bundle's plugin list back. IDs of plugins that don't load, such as deleted plugins, may appear in the list, and the Claude Tag API (beta, for Claude Enterprise organizations) lets an update include them. Reads and updates answer with the same shape, a `bundle_plugins` object, whose `plugin_ids` shows the new list after an update:

```json
{
  "type": "bundle_plugins",
  "bundle_id": "capp_011CZkZjLP1cWxj5EtMmdgbq",
  "plugin_ids": ["plugin_01Hq3vX8kZcN2mB7pR4tY9wL"]
}
```